Model charges at a wedding-planning service look too high for the number of itineraries that its agent actually delivered. The developer notices that the most detailed itineraries never arrive: each one stalls for minutes, starts over, and finally errors out.

That pattern fits a buffering model gateway in front of a self-hosted Claude Managed Agents server that streams. The gateway is the service that model calls travel through, and buffering means that it holds a reply rather than passing pieces along. The server's `limits.stream_idle_timeout` is 5 minutes by default. Once buffering holds a reply past that limit, the server retries until the turn fails. Each attempt might be billed, so an itinerary that was never delivered can still cost money more than once.

The developer should turn off buffering in the gateway. If that isn't possible, turning off streaming on the server is the alternative.